While reading about a fix for a SQL injection, a penetration tester notices a bullet about a command injection in an unrelated admin page and asks whether the patch fixes that too. It does not. In the Claude Security plugin for Claude Code, a fresh reviewer challenges each diff, and the `F<n>.md` note lists the attack paths that reviewer reported. This holds for written patches and for declined units, the findings that got no patch.

Each path appears under its kind. `opened` means the change opened it. `still_reachable` means the finding's exploit works by another route. `set_aside` covers a path that is pre-existing and unrelated to the finding. The note marks a set-aside path as not addressed here, so the tester should treat the command injection as separate, remaining work.